**Nothing ran, not blocking: no file is covered** is a Claude Approvals check title that appears when Approvals did not evaluate a pull request. The title is the text beside the check's name in GitHub's list of checks. If the files that the pull request changes ought to get a review, ask whoever maintains the policy file, `.claude/approvals.yml`, to cover them. The maintainer can be found by seeing who last changed that file on the default branch.